Before writing anything, Mei, a student building a tutoring site in Vue, wants sample code to study, and her teammate wants an example for the backend auth endpoint.

The Zoom plugin's Meeting SDK skill, `build-zoom-meeting-sdk-app`, lists Zoom's official Zoom Meeting SDK samples, all hosted under github.com/zoom. Mei's match is `meetingsdk-vuejs-sample`, at https://github.com/zoom/meetingsdk-vuejs-sample. Her teammate's is `meetingsdk-auth-endpoint-sample`, listed under the type Auth.

Other web teams have `meetingsdk-web-sample` for Web, `meetingsdk-web` for Web NPM, `meetingsdk-react-sample` for React and `meetingsdk-angular-sample` for Angular. Two repositories target Linux: `meetingsdk-headless-linux-sample`, listed as Linux Headless, and `meetingsdk-linux-raw-recording-sample`, listed as Linux Raw Data. The skill labels all eight as official samples by Zoom and points to `general/references/community-repos.md` for a full list of repositories.